**Server-side fallback on the Claude API**

Server-side fallback is a beta feature of the Claude API. A request opts in by setting the `fallbacks` parameter and sending the beta header value `server-side-fallback-2026-07-01`. When a safety classifier refuses that request, the API retries it on another model and returns one response to the caller. Nothing other than such a refusal triggers the fallback, so rate limit and overload errors still come back to the client. The feature is offered in beta on the Claude API and on Claude Models on Google Cloud (Anthropic managed).